**Q: I've configured plenty of integrations by hand and I like seeing every piece. For @Claude, I assume the recommended route is to build the credential and network rule myself, even if there's a template for the service?**

No, the recommendation runs the other way. The `config-guide` skill of the claude-tag-troubleshoot plugin (repository anthropics/claude-tag-plugins) says: "Use a preset whenever one exists for the service you're integrating." A preset is a one-click integration template in the @Claude admin UI. Selecting one creates the credential, the network rule and, where applicable, the MCP server entries for a common integration, so none of them has to be written by hand. Before you start authoring anything, check whether your service already has a preset.